Debug logs from a podcast studio's pitch-deck helper show some follow-up requests going out with a blank container id. The Go code copies the id from the previous Claude response unconditionally, and its author had looked for a nil value that never appeared.

In the Anthropic Go SDK, `response.Container.ID` is the empty string `""` when the response has no container. The guard is therefore a string comparison, made before the id is reused. The helper loads Agent Skills, so its follow-up `anthropic.MessageNewParams`, called `next`, is built with the non-beta `OfContainers` variant and the same `Skills`, and the id is attached only when one exists:

```go
next.Container = anthropic.MessageCreateParamsContainerUnion{
    OfContainers: &anthropic.ContainerParams{Skills: skills},
}
if response.Container.ID != "" {
    next.Container.OfContainers.ID = anthropic.String(response.Container.ID)
}
```

With the check in place, `ID` stays unset after a response that had no container, and `next` still loads the skills.